For the feature support table and Component View reference of the Zoom Meeting SDK for web, the file to open is `meeting-sdk/web/component-view/SKILL.md`. Cross-platform notes on breakout rooms are kept in `meeting-sdk/references/breakout-rooms.md`. Examples for the other web view type, Client View, are covered by `meeting-sdk/web/client-view/SKILL.md`, and such examples often show breakout room API methods on `ZoomMtg`. All three pointers are listed in "Web Component View: Breakout Rooms (What's Possible)", a reference in the partner-built Zoom plugin within Anthropic's knowledge-work-plugins GitHub repository.